claude-for-msft-365-install, from the anthropics/financial-services repository, is a Claude Code plugin and not a Cowork plugin. It walks an IT admin through three tasks for the Claude Microsoft 365 add-in: generating the customized add-in manifest, granting Azure admin consent, and writing per-user routing config via Microsoft Graph. The first line below installs it and the second runs its setup command:

```bash
claude plugin install claude-for-msft-365-install@claude-for-financial-services
/claude-for-msft-365-install:setup
```